Noor reviews open-source contributions and often clones repositories from strangers. Before trusting one, she likes to see which external tool servers it defines. She asked whether merely listing them in Claude Code could start them.

Claude Code 2.1.196 included a security fix for this case. A repository can define MCP servers in `.mcp.json` and approve those servers itself through a committed `.claude/settings.json`. Since 2.1.196, `claude mcp list` and `claude mcp get` no longer spawn servers that a repository self-approved that way. Noor can run:

```bash
claude mcp list
```

In an untrusted workspace she sees this status:

```
⏸ Pending approval
```

The fix names those two commands and servers self-approved through a committed settings file. Noor should confirm she is on version 2.1.196 or later before relying on it when inspecting an unfamiliar clone.